`azure.workload.identity/client-id` is the annotation that a Kubernetes ServiceAccount needs for Entra Workload Identity on Azure Kubernetes Service (AKS), the Entra-mediated way for pods to authenticate to the Claude API. Its value is the Client ID of the user-assigned managed identity. The `azure-workload-identity` webhook reads the annotation and injects `AZURE_CLIENT_ID` into the pod.

```yaml
apiVersion: v1
kind: ServiceAccount
metadata:
  name: claude-inference
  namespace: inference
  annotations:
    azure.workload.identity/client-id: <IDENTITY_CLIENT_ID>
```